Ines, a director of engineering, wants to show each team its share of last month's Claude costs. The provider's bill is no help, because everything appears under one shared credential.

The Claude apps gateway's cost report, `GET /v1/organizations/analytics/cost`, can break the total down. It requires gateway v2.1.317 or later and a `starting_at` timestamp, and it covers up to 31 days in USD cents. Setting `group_by[]` to `actor` gives a row per developer, and setting it to `rbac_group_id` gives a row per identity provider group:

```bash
curl -sS -G https://claude-gateway.internal.example.com/v1/organizations/analytics/cost \
  -H "x-api-key: $GATEWAY_ADMIN_READ_KEY" \
  --data-urlencode "starting_at=$STARTING_AT" \
  --data-urlencode "group_by[]=rbac_group_id"
```

One caution matters for her slides: a developer who belongs to several groups counts in each group's row. An engineer in both the mobile and platform groups appears twice, so adding up the group rows counts that spend twice.